Editing by hand was going slowly. A climbing-gym route-description tool calls Claude through more than one cloud, and Sofia kept mixing up which calls take the gym's identifier in a header and which take it in the body.

Claude Code can do this part. What she is adding is user profiles, whose IDs attribute each request to an end customer, and there is a subcommand for it:

```
/claude-api user-profiles
```

The code it writes puts each user profile ID where that cloud platform needs it, for example in the request body on Amazon Bedrock.

Linking stays with Sofia, because the subcommand doesn't link accounts, projects or organizations. For Amazon Bedrock she still links each AWS account that sends IDs to the organization that creates her profiles. She picks that organization carefully, as she can't undo a link herself.